"The hosted service," in the vocabulary of self-hosted Claude Managed Agents, means the service as Anthropic runs it. Its counterpart, "your server," means the service as you run it, backed by its own database. The API is identical on both. Your code and scripts therefore reach your server with the SDK or the `ant` CLI, and the general Managed Agents documentation holds for it too. A list of differences from the hosted service names the main exceptions.